**120 of 228 tests done: reporting the midpoint to Claude**

Halfway through a test run, an application can tell Claude what has happened without ending the async tool call that started it. It gathers the output that came in since the previous request into one block, because each report uses up a request and a Claude response:

```json
{
  "type": "tool_result",
  "tool_use_id": "toolu_01",
  "content": "Job 12: 120 of 228 tests done so far. FAILED test_login",
  "status": "running"
}
```

On the Claude API this block is a late result with `running` status, known as a progress update.